**How to remove a Slack channel from Claude Tag with the Python SDK**

The Claude Tag API is a beta feature that only Claude Enterprise organizations can use, and its beta header is `experimental-claude-tag-2026-10-21`. Put an Enterprise Admin API key in `ANTHROPIC_API_KEY` before you start.

1. **Switch Claude off.** Look up the channel's ID, which begins with `slch_`, and change its `enabled` setting to `false` (the field is `Enabled` in C# and Go). The API protects channels in use by usually rejecting a removal while Claude is on. If your organization has a restricted compliance configuration, such as zero data retention, the setting can't be changed and removal succeeds with Claude on, so finding the ID is enough.

2. **See what the channel would inherit.** This matters if Claude must remain off. Call List Slack Workspaces with `include_inherited` set to `true` and locate the channel's workspace. A workspace whose `enabled` is `true` would bring Claude back after removal, so in that case keep the channel. For a channel shared across an Enterprise Grid, the check is insufficient.

3. **Save what you need.** There is no undo. Review the channel in claude.ai, because configuration that the API doesn't display, such as the plugin list, is deleted too. Export the transcripts you must keep; they identify the channel by its agent ID.

4. **Send the delete request.**

```python
client = anthropic.Anthropic()

deleted = client.beta.organization.claude_tag.slack_channels.delete(
    "slch_011CZkZmRt4vNq8sHbYw2KdX"
)

print(deleted.slack_channel_id)
```

The printed value is the ID of the channel that was removed.